Holding the Action button can bring up Claude for iOS on a device running iOS 18 or above, a gesture described as Hold to Open. For the hold to reach the Claude app, the button must first be set up in the Settings app, under "Action Button," then "Controls," then "Choose a Control...". The control to select there is "Open Claude".